An hour after each law firm connects to a legal research tool, the firm's token dies, and the developer's workaround is a banner asking users to come back and click through once more.

With Linked billing (beta, Claude API), a customer's access token bills only that customer and expires within 1 hour. A refresh token obtains new access tokens without asking the customer. For firms that are already linked:

1. In the Claude Console, open the app's **Permissions** tab and turn on **Offline access**.
2. Send each firm through the same approval again, with its existing user profile and without unlinking it, requesting these scopes:

```
billing:attribution offline_access
```

3. The code exchange, where the back end trades a one-time code for a connection, returns a new connection ID. Overwrite the stored ID with it.

A request sent within minutes of the scope change can get `invalid_scope`; wait and resend.